Scoreboard screens in a bowling alley chain freeze now and then, and restarting the display service is the familiar cure. The chain's maintenance agent runs on Claude Fable 5.1 and has been told to work without asking permission at each step. The developer worries it might restart the service on league night whenever a screen stalls, even if the network is at fault.

The autonomy block, the system prompt addition that keeps Claude Fable 5.1 working unattended, ends with a safeguard for this:

```text
Before running a command that changes system state (such as restarts, deletes, or config edits), check that the evidence actually supports that specific action. A signal that pattern-matches to a known failure may have a different cause.
```

With that paragraph included, a frozen screen alone doesn't justify the restart. The model is told to first confirm that the evidence points to restarting that service.